Separate NuGet packages deliver the platform-specific clients for Claude in Anthropic's official C# SDK, so a project adds the package for the platform it targets. A Foundry project imports `Anthropic.Foundry` to get `AnthropicFoundryClient`, and a Vertex project imports `Anthropic.Vertex` to get `AnthropicVertexClient`. The `Anthropic.Aws` namespace provides `AnthropicAwsClient`. Bedrock has its own namespace, `Anthropic.Bedrock`, where the client is called `AnthropicBedrockMantleClient`.

```csharp
// In a project that targets Foundry
using Anthropic.Foundry; // AnthropicFoundryClient
```